To plan next quarter's training, the IT team at a hotel chain on Claude Enterprise wants to see what kinds of tasks staff hand to Claude. Some start Cowork sessions from claude.ai on the web or a phone; others run Cowork or Claude Code on their laptops.

The Compliance API returns transcripts for both groups, under separate paths. Cowork sessions started on claude.ai web or mobile arrived on August 3, 2026, under `/v1/compliance/apps/sessions/remote`. Cowork and Claude Code sessions that run on users' machines followed on August 11, 2026, under `/v1/compliance/apps/sessions/local`. Both were released in beta for Claude Enterprise organizations, and the session endpoints left beta for Cowork and Claude Code sessions on August 26, 2026.

No new credential is needed: both paths use the existing Compliance Access Key with the `read:compliance_user_data` scope.